A usage dashboard that estimates tokens from the displayed reply can undercount Claude API responses that involve thinking. The full reasoning is counted as output, even though the response shows it in summarized form or not at all. The gap is expected and doesn't signal a counting error. To split the total into reasoning and everything else, have the dashboard record the share that the response reports in `usage.output_tokens_details.thinking_tokens`.